Every intermediate list saved during a large overhaul of a Claude organization's IP allowlist takes effect, so each must include the address you send from. Replacement ranges should go in ahead of the removal of the ranges they supersede. A list that is already full can't hold old and new together; make room by dropping unused ranges or merging several into one broader range. Build each write on the previous response and continue until the target is reached. This batching is needed because the beta Admin API accepts at most 450 additions plus removals per request.